**Q: Is capitalizing MUST in an Agent Skill a legitimate technique, or just shouting?**

It's legitimate, and it is one of several options. When the Claude instance using your Skill (Claude B) overlooks a rule, you bring the problem to the instance that helps refine the Skill (Claude A). Claude A might recommend stronger language, such as "MUST filter" instead of "always filter." It might also suggest reorganizing the Skill so rules are more prominent, or restructuring the workflow section. Whichever changes you apply, follow up by testing again with Claude B on similar requests. If test accounts slipped into a regional sales report, for instance, ask for comparable reports and see whether the filter is now applied.